Someone asking which terms govern the ability to continue a paused Claude turn should look in two places. One is the agreement the customer has with Anthropic, of which the Commercial Terms of Service is an example. The other is the Service Specific Terms, specifically the part titled Beta Services. Both apply since Resumable Messages is offered as a beta feature.